On Claude Platform on AWS, `anthropic_workspace` is only the first half of a two-configuration setup in the Anthropic Terraform provider. Applying it creates a workspace in the `aws_region` of its provider block. To work inside that new workspace, write a second configuration and set the new ID as `workspace_id` in that configuration's provider block.

```hcl
# First configuration
provider "anthropic" {
  platform       = "aws"
  aws_region     = "us-west-2"
  aws_account_id = "123456789012"
  workspace_id   = "wrkspc_01AbCdEf23GhIj" # existing workspace
}

resource "anthropic_workspace" "research" {
  name = "research"
}
```